**Q: Lifespan function yields a db connection. How does a FastMCP tool get it?**

The tool gets it through its `ctx: Context` parameter, which FastMCP (the high-level framework in the official MCP Python SDK) can inject automatically. A lifespan function initializes resources that persist across requests. In the Python guide of Anthropic's mcp-builder skill (anthropics/skills repository), that function yields `{"db": db, "config": config}`, and a tool reads the connection with this pattern:

```python
@mcp.tool()
async def query_data(query: str, ctx: Context) -> str:
    '''Access lifespan resources through context.'''
    db = ctx.request_context.lifespan_state["db"]
    results = await db.query(query)
    return format_results(results)
```

The `"db"` key used on `ctx.request_context.lifespan_state` matches the key in the dict that the lifespan function yielded.